A learner who already prefers another AI chatbot can keep using it for practice, since the principles and skills of AI collaboration being taught carry across different AI systems. This freedom of choice applies to "AI Fluency: Framework & Foundations" on Claude Academy. Claude, the AI assistant made by Anthropic, appears in that course's examples, but any language model is welcome.